When the agent in an outcome-oriented Claude Managed Agents session begins another round of work after rubric grading, the verdict was `needs_revision`. When the work met the rubric and the session went `idle`, it was `satisfied`. Three other values are possible in this beta feature: `failed`, `interrupted` and `max_iterations_reached`. A client reads whichever applies from the `result` field of the `span.outcome_evaluation_end` event.